**An open strict tool call is dropped from the next request**

When a strict tool's call streams from the Claude API and its block remains open with truncated input, the client omits that call from the following request. For strict tools, execution happens only when the stop reason is `tool_use`. This handling differs from the usual response to invalid JSON under fine-grained tool streaming (`eager_input_streaming`), in which the raw string goes back to Claude inside an error tool result. An open strict call does not get that treatment, known as the `INVALID_JSON` pattern.